**We just got a puppy and I've been writing down how much she grows. Is the graph-maker part of the Graph Maker plugin meant only for business numbers like sales?**

It isn't limited to business data, and a puppy's growth is one of its named examples. The `graph-maker` component of Pagespool's Graph Maker plugin, listed in the Claude marketplace, is described as being for use when someone has numbers and wants to see them as a graph or a chart. The examples given for a line graph are temperatures, running times, savings, sales, visitors, prices and the growth of a puppy, so personal records sit alongside commercial ones.